Checking for secrets before a file is written is the job of the first `PreToolUse` entry in the advanced plugin example of the plugin-structure skill, in Anthropic's claude-plugins-official repository. That entry matches the Write and Edit tools with `"matcher": "Write|Edit"`, and its single hook is a command hook with `"timeout": 30`. The script that the example Claude Code plugin `enterprise-devops` calls for this is `hooks/scripts/security/scan-secrets.sh`:

```json
"type": "command",
"command": "bash ${CLAUDE_PLUGIN_ROOT}/hooks/scripts/security/scan-secrets.sh",
"timeout": 30
```